A language-learning app gives each learner a memory store for use with Claude Managed Agents and keeps its own inventory of them. A notification arrives about a new store that the app's code never requested, and a cleanup script that archives the same store twice hears back only once.

Both observations match how the webhooks work. `memory_store.created` fires when you create a memory store, and also when an Anthropic-operated process clones one of your stores. The inventory handler should accept stores that did not originate from its own calls, fetching the store to record its current state.

`memory_store.archived` fires when a store is archived. Re-archiving an already-archived store emits nothing, so the script should not wait for a second event. An endpoint receives only the types it subscribes to in Console under Manage -> Webhooks.